**Python, Anthropic SDK: how do I loop over the text as Claude Opus 5.6 produces it?**

Open `messages.stream(...)` in a `with` block and iterate over `text_stream`, which yields the pieces of text one after another:

```python
import anthropic

with anthropic.Anthropic().messages.stream(
    max_tokens=1024,
    messages=[{"role": "user", "content": "Hello"}],
    model="claude-opus-5-6",
) as stream:
    for text in stream.text_stream:
        print(text, end="", flush=True)
```

The call takes the familiar Claude Messages API arguments: `model`, `max_tokens` and `messages`. The name after `as` is the stream object, and the loop runs inside the `with` block. In the `print` call, `end=""` keeps the fragments on a continuous line and `flush=True` shows each one immediately.